**A `404` on the opening request**

A nightly job that tags projects through the Claude Admin API (project tags beta) should end its run if its first request comes back with a `404` error. That first request should be the one that lists the organization's tag keys: List Project Tag Keys, sent as `GET /project_tag_keys` under `https://api.anthropic.com/v1/organizations/apps`. The rule holds for any code that calls the project tag endpoints.